**Q: I'm new to evals. In the Claude Cookbook's RAG notebook, does a person read every answer and decide whether it's right?**

No, a Claude model acts as the judge. In the end-to-end evaluation of the Retrieval Augmented Generation (RAG) guide (July 2, 2024), the judge compares each Generated Answer from the pipeline with a reference Correct Answer. It writes its reasoning in `<explanation>` tags and a true or false verdict in `<is_correct>` tags, and both sit inside `<content>` tags. A shortened verdict looks like this:

```
<content>
<explanation>The Generated Answer is correct. ...</explanation>
<is_correct>true</is_correct>
</content>
```

In the recorded run, Claude 3.5 Sonnet was the judge and Claude 3 Haiku generated the answers being graded.